# Code review: a preview handler that never lets go

**Context:** Python SDK, Claude Managed Agents (beta, header `managed-agents-2026-04-01`), reading a session-level stream opened with `event_deltas=["agent.message"]`. The submitted loop body handles live text previews:

```python
match event.type:
    case "event_start":
        previews[event.event.id] = accumulate_managed_agents_event(None, event)
    case "event_delta":
        previews[event.event_id] = accumulate_managed_agents_event(None, event)
    case "session.status_idle":
        break
```

**What is right.** Keeping a `previews` dict is correct. The Python helper tracks content-block `index` values but leaves keying by event `id` to the caller, as the TypeScript and PHP helpers do. The Go, Java, Ruby and C# helpers do that keying themselves. Breaking on `session.status_idle` also suits a session-level loop.

**Change 1: pass the existing snapshot.** The delta branch hands the helper `None` every time. It should pass the stored snapshot, and both branches should store a result only when it isn't `None`:

```python
preview = accumulate_managed_agents_event(previews.get(event.event_id), event)
if preview is not None:
    previews[event.event_id] = preview
    text = "".join(block.text for block in preview.content)
```

**Change 2: reconcile.** Nothing handles the buffered `agent.message`, which is the record. It must replace the preview and remove it from the map:

```python
case "agent.message":
    preview = accumulate_managed_agents_event(previews.pop(event.id, None), event)
```

**Change 3: close orphans.** When a turn errors or is interrupted, the buffered event might never come, but `span.model_request_end` still does. No deltas follow it for an unreconciled preview, so close whatever remains:

```python
case "span.model_request_end":
    previews.clear()
```